**Code review question: a teammate wrote a `while True` loop with `httpx` to read Claude Managed Agents events. Approve it, or ask for a rewrite?**

Ask for the SDK version unless something rules it out. The Python SDK has one call for each reading style: `client.beta.sessions.events.stream()` for the real-time Server-Sent Events stream, and `client.beta.sessions.events.list()` for paginated polling. Both handle timeout and retry sanely. A hand-written raw HTTP loop takes that job on itself and has to enforce its own wall-clock deadline, because `httpx` and `requests` timeouts are per-chunk read timeouts that reset whenever a byte arrives. If the loop stays, confirm that it tracks elapsed time and can break or cancel a request that runs over.